# Worked example: interpreting an External Storage status

An engineer uses the Anthropic Terraform provider (public beta) to look up a bucket through the `anthropic_beta_external_storage` data source. External Storage is a bucket in the organization's own cloud account that Anthropic writes inference data to from attached workspaces. The lookup takes one required argument, `external_storage_id`.

Suppose the storage is `draining`, and the engineer finds two of its values set as follows:

```
status.draining.healthy         = true
status.draining.removal_started = true
```

**First, the check result.** `healthy` being true means the bucket passed its latest recorded check. The flag can stay `true` after a bucket stops working, so the engineer keeps it out of monitoring.

**Second, the time of that check.** To learn when the latest recorded check ran, the engineer reads `status.draining.last_checked_at`, a String holding the time in RFC 3339 format. The same pair of read-only attributes, the Boolean `healthy` and the String `last_checked_at`, also appears under `status.active` and `status.available` with the same meanings, so these first two steps would be unchanged for storage in either of those statuses.

**Third, the removal flag.** `removal_started` being true means that a delete has already started removing this storage. Three consequences follow:

1. The removal can't be undone.
2. The storage can no longer be attached.
3. Another delete finishes the removal.

**Conclusion for this bucket.** The two values answer separate questions. One records that the last check passed, and the other records that an irreversible removal is under way. The engineer cannot attach the storage to a workspace, and a further delete will complete its removal.